A solo founder runs her startup's AWS account herself and logs in to the web console as an IAM user every day. To use Claude Code on Amazon Bedrock she assumed she would need to generate a key pair and keep it on her laptop.

The login she already has can do the job. With the AWS Management Console credentials method, she signs in through her browser using those console credentials and receives temporary credentials. AWS recommends this approach for people who access their AWS account as the root user, as an IAM user, or through federation with IAM, so it fits her case. The sign-in uses the `aws login` command, which requires AWS CLI 2.32.0 or later.

Someone who reaches AWS through IAM Identity Center is in a different position and should use an SSO profile for Claude Code instead.